**Briefing: Social Posts Skills - Automations.app**

**What it is.** Social Posts Skills - Automations.app is a plugin listed in the Claude marketplace on claude.com. It bundles 15 Agent Skills for organic social media posts, meaning posts that are not paid advertisements. The listing calls the skills platform-neutral.

**What it covers.** According to the listing, the skills address these areas of organic social work:

- briefs, hooks and copy variants
- carousel storyboards, short-video captions and threads
- repurposing and calendars
- accessibility, community drafts and UGC (user-generated content) rights
- analytics and experiments
- link and CTA (call to action) review
- editorial approval

**How it is built.** The listing describes the plugin as "Instruction-only; no built-in network client or telemetry." By that account, the package consists of instructions, and it brings neither its own network client nor its own telemetry.

**One skill in detail.** Community drafts are the job of `social-community-reply-drafts`. This skill works on comments that are supplied to it. It triages those comments and then drafts one of two things: respectful public replies that are reviewed by a human, or suggestions for a private follow-up. Its description sets two limits, since the skill does this work without sending content and without moderating content. A community manager who uses it therefore receives sorted comments and draft text for a person to review.